A production workload that relies on data-retention guarantees needs a check before it moves from Amazon Bedrock to Claude Platform on AWS, because the relevant arrangement is not on by default. An Anthropic account representative enables it on request, just as with the first-party Claude API. The arrangement is Zero Data Retention, or ZDR. Verify that the organization has it, and separately verify that it covers each model in use, since a ZDR arrangement might not apply to every model.